Any member's chats, files, and projects can be read or deleted by the district's primary owner when a teacher uses Claude for Teachers through a district organization. The tool for this is the Compliance API, which the primary owner can turn on. Teachers in such an organization also depend on district admins for the set of models, connectors, and features available to them, and those admins can manage membership and roles.